**Faster Grep and Glob in Claude Code on Windows**

Searches with Grep and Glob sped up on Windows on December 17, 2026, because Claude Code 2.1.352 started reusing a single search process. Bedrock, Vertex and Foundry users received the speedup as well. Opting out takes two things: `rg` on `PATH`, and the variable `USE_BUILTIN_RIPGREP` set to `0`.

```
USE_BUILTIN_RIPGREP=0
```